**I updated my deployment, but the current run didn't change**

*I turned on `async_tools` for a Claude Managed Agents scheduled deployment while a run was in progress. The update went through, yet that run's agent still waits on every tool call. Bug?*

That is the expected behavior. A scheduled deployment accepts `async_tools` on create and on update, and each run's session copies the deployment's value. A change therefore applies from the next run. The session already in progress keeps the value it was created with, because on a session the field is create-only and no session update turns async tools on or off.

To confirm after the next run starts, look at `async_tools` in that run's session response.